**Q: I assumed that a Zoom user made with action "create" can be used the moment the API call returns. Is that how it works?**

No. According to the user-and-meeting creation guide in the Zoom plugin for Claude (anthropics/knowledge-work-plugins), the `create` action on `POST /users` sends the new user an activation email, and the account activates when the user clicks the link in that email. The guide rates `create` as best for standard provisioning.

Its example code reflects the delay by returning the new user with a pending status:

```javascript
status: 'pending'  // User needs to activate via email
```

The guide's flow therefore waits for activation before creating a meeting, either by polling `GET /users/{userId}` until the status is `"active"` or by listening for the `user.activated` webhook.